**Our integration tests treat any feature that doesn't error in our HIPAA-enabled org as approved for PHI. A reviewer flagged that logic. Is the reviewer right?**

The reviewer is right. On the Claude API, a feature that is not HIPAA eligible remains outside HIPAA readiness even when the request succeeds. Some non-eligible requests return a `400` error and others go through. The browser use tool is an example of the second kind: it is not covered under HIPAA readiness, yet requests that include it are not blocked.

Either way, PHI (protected health information) must never be sent through a non-eligible feature. Base your approved list on the HIPAA column of Anthropic's feature eligibility table, and consult the HIPAA error handling guidance when a request does return `400`.